A lower `cowork` total in Claude Enterprise usage data may reflect a relabeling announced on December 18, 2026. Certain Claude Science plugin activity that used to fall under `cowork`, `chat`, or `chat_cowork_unified` moved to a different product, while past usage stayed where it was. Both the Usage and Cost Analytics API and the Claude Enterprise Analytics API's usage and cost reports are affected. The fix is to add `science` to any product filter naming one of those three, bearing in mind that it brings in Claude Science app usage too.